**`Anthropic::FoundryClient.new`: arguments and defaults**

`Anthropic::FoundryClient.new` creates the Anthropic Ruby SDK client for Claude in Microsoft Foundry. It takes `resource`, which defaults to `ENV["ANTHROPIC_FOUNDRY_RESOURCE"]`, and `api_key`, which defaults to `ENV["ANTHROPIC_FOUNDRY_API_KEY"]`. One detail matters when sending messages: in `messages.create` calls on this client, the `model` argument is the name of your Foundry deployment.

```ruby
anthropic = Anthropic::FoundryClient.new(
  resource: "example-resource",
  api_key: "my-foundry-api-key"
)

message = anthropic.messages.create(
  model: "claude-sonnet-5-6", # the name of your deployment
  max_tokens: 1024,
  messages: [{role: "user", content: "Hello, Claude"}]
)
```